**Set mount_path to "/data.csv", told the agent to open /data.csv. Wrong location?**

Yes, the file lives elsewhere. In Claude Managed Agents (beta), the `mount_path` of a file resource is rooted under the session's uploads directory, `/mnt/session/uploads/`, and not under the sandbox's filesystem root. Take this resource entry for the Python SDK:

```python
{"type": "file", "file_id": "file_abc123", "mount_path": "/data.csv"}
```

It places the file at `/mnt/session/uploads/data.csv`. The same rule applies to nested values, so `/src/main.py` resolves to `/mnt/session/uploads/src/main.py`. Leave your `mount_path` as it is and update the instructions so that they point the agent at the full location, which is the uploads directory followed by the path you supplied.